The request log of a textbook distributor's Slack admin tool shows a clean split: each `DELETE` went through, and each `POST` failed with `403`. The developer suspects a bug in how the tool builds request bodies.

The code in those responses, `compliance_configuration_restricted`, points elsewhere. The tool uses the Claude Tag API, in beta for Claude Enterprise organizations only. When an organization has a restricted compliance configuration, such as zero data retention, this API refuses every `POST` request. Shrinking the body doesn't help, since even a `POST` that only clears a value is refused. `DELETE` requests are still accepted, which explains the split in the log.

The developer's next step is to ask the Anthropic account team what the organization can change. The same code can also come from a customer-managed encryption key, where the API can refuse some requests.